`max_iterations_reached` is a `result` value on the `span.outcome_evaluation_end` event in Claude Managed Agents (beta). It relates to `max_iterations`, the limit set on `user.define_outcome` (default 3, maximum 20). Once this result appears, no further grader cycles run. The agent may still perform one final revision, after which the session goes `idle`.